Halfway through drafting a single Terraform file, an engineer at a drone inspection reporting company hits a loop. The file should create a new workspace on Claude Platform on AWS and then manage resources inside it, but the provider block needs that workspace's ID before the workspace exists.

The Anthropic Terraform provider handles this with two configurations. Configuration one, whose provider block points at an existing workspace, applies the resource:

```hcl
resource "anthropic_workspace" "inspections" {
  name = "inspections"
}
```

The new workspace lands in the `aws_region` of that first configuration's provider block. After the apply, the engineer puts the new ID into the provider block of configuration two:

```hcl
provider "anthropic" {
  platform       = "aws"
  aws_region     = "us-west-2"
  aws_account_id = "123456789012"
  workspace_id   = "wrkspc_01AbCdEf23GhIj"
}
```

There, `aws_region` must be the new workspace's region, which is the one the first configuration used.